Three lines make up the minimum Anthropic Terraform provider block for Claude Models on Google Cloud (Anthropic managed), and none can be dropped. One line chooses the platform, one names the project, and one names the workspace, which is needed even when you use the Default Workspace. In HCL those lines are `platform` with the value `"google_cloud"`, `google_cloud_project` with an ID such as `my-project-id`, and `workspace_id` with an ID such as `wrkspc_01AbCdEf23GhIj`.

```hcl
provider "anthropic" {
  platform             = "google_cloud"
  google_cloud_project = "my-project-id"
  workspace_id         = "wrkspc_01AbCdEf23GhIj"
}
```